**Worked example: from a new campaign to a CRM record with the XO Medtech plugin**

Suppose a user has a campaign in XO Medtech with no outreach started and has added the XO Medtech plugin to Claude. Three of the plugin's skills, which are named tasks with stated uses, cover the path from choosing contacts to sending one of them to the CRM (customer relationship management system).

First, the user says they want to start outreach on the campaign. The plan-outreach-sequence skill is meant for that request, and also for planning who to contact next. It picks a segment of companies and contacts in the campaign and drafts their first outreach emails for review.

Next, the user reads one draft and decides that it should sound more like their own writing. The draft-in-my-voice skill fits here, because it drafts or redrafts an outreach email for an XO Medtech contact using one of the user's saved voice prompts. The same skill writes LinkedIn messages, so it also applies if the user prefers that channel for this contact. A user who wants another voice prompt available can save a new one through draft-in-my-voice.

Finally, the user is satisfied with the email and wants the contact in the CRM. The push-approved-to-crm skill approves the contact's outreach email in XO Medtech and sends three things to the organization's connected CRM: the contact, their company and the email. It does this with the user's confirmation at each step.